**Q: Our approval UI sends the confirmations for custom tool calls in Claude Managed Agents. Surely the SDK's session tool runner only trusts confirmations that come from our app?**

It doesn't distinguish senders. The session tool runner, which executes custom tool calls for you in the Python, TypeScript and Go SDKs, acts on the first confirmation a call receives, no matter who sent it.

The consequence is that an agent able to reach your API credentials can send the `user.tool_confirmation` event for its own call, and the runner will act on it before your reviewer has answered. An `ask` then no longer guarantees that a person approved the call. Keep API credentials out of the agent's reach so that the first confirmation is one your application sent.